A freelance web developer uses one account for an agency contract and another for her own projects. On her MacBook she logs out of Claude Code and back in every time she changes hats, and she wants two logins stored side by side.

The `CLAUDE_CONFIG_DIR` environment variable gives her that. When it is set, Claude Code keeps `.credentials.json` under the named directory. That includes the file macOS falls back to when the Keychain rejects a write. Claude Code also keys its macOS Keychain entry to the directory, so a session started with a different `CLAUDE_CONFIG_DIR` reads a different entry.

She picks one directory per account, sets the variable before running `claude`, and signs in once under each. If a session later can't see a login she saved, the first thing to compare is the value of `CLAUDE_CONFIG_DIR`.